Keeping secrets out of the repository is one of the basic requirements for deploying a Zoom Team Chat or Chatbot integration, as stated by the partner-built Zoom plugin in Anthropic's knowledge-work-plugins repository. Chatbot verification is associated with `ZOOM_SECRET_TOKEN`, and `ZOOM_BOT_JID` is the other chatbot value. The plugin's deployment guide gives the full list in this order:

- `ZOOM_CLIENT_ID`
- `ZOOM_CLIENT_SECRET`
- `ZOOM_BOT_JID` (chatbot)
- `ZOOM_SECRET_TOKEN` (chatbot verification)